The lessons.md file in Anthropic's Claude on-call system is a running incident log that Claude appends to automatically, and one entry concerns the engineer who built the system. Sachin Malhotra, writing on August 18, 2026, called it his favorite. He had made an assumption from a config file before checking the metrics, and Claude afterward recorded: "query the data first, then theorize. Config tells you what could go wrong; metrics tell you what did."